**The `unpair` command in the Hardware Buddy BLE protocol**

`{"cmd":"unpair"}` is the command that the Claude desktop app sends to a Hardware Buddy device when the user clicks **Forget**. The device handles it by erasing its stored Bluetooth LE bonds, so that the next pairing shows a fresh passkey. Like any other command with a `cmd` field, it gets a matching ack.

```
desktop:  {"cmd":"unpair"}
device:   {"ack":"unpair","ok":true}
```